"What do I promise the owner?" asks the developer at a moving company whose quote-and-rescheduling inbox is going from Claude Sonnet 4.6 to Claude Sonnet 5. He plans to strip dated instructions from the system prompt and has drafted a slide claiming fewer wrong answers.

That cleanup is a prompt audit, a check of the prompt against the model that now runs it. For this migration, the measured benefit is savings. In Anthropic's 44-ticket support-desk evaluation, reported August 8, 2026, the audit took 14% off the cost per ticket on the Claude Sonnet 4.6 to Claude Sonnet 5 move, and the accuracy differences were within noise.

The slide should therefore describe lower cost at the same accuracy. The rise from 92% to 97% in the same evaluation belongs to Claude Opus 5 and should not be quoted for Claude Sonnet 5.